Zoom Webhooks deliver meeting lifecycle events, according to the "Retrieve Meeting Details and Subscribe to Events" guide in the partner-built Zoom plugin for Claude. The events it lists are started, ended, participant_joined/left and recording_completed. Zoom WebSockets deliver the same events as webhooks, the guide says, but with lower latency. Both systems are account-level in scope.